**Requesting a draft review from Claude**

A draft review in consulting case practice means pasting a recommendation into Claude before finalizing it. A sample prompt: "Here's my draft recommendation for the restaurant expansion case: [paste your analysis]. Is my logic sound? What assumptions am I making that I haven't tested? What would make this recommendation stronger?" The request is meant to draw specific feedback on logical gaps, weak conclusions, or missing analysis.